**I'm new to Claude Code. A teammate shared an artifact with me, and I'd like to bring it into my session. Where do I find it?**

Type `/artifacts`. Claude Code lists the artifacts that you own along with the ones that other people have shared with you, so your teammate's artifact belongs in that list. From there you have three choices for an artifact: attach it to the current session, open it in your browser, or copy its link.

For your case, pick the shared artifact and attach it. The `/artifacts` command is available wherever artifacts themselves are available, so it depends on your having that feature.